Datapack-builder, a skill in the investment-banking plugin of Anthropic's financial-services repository, lists key metrics for Technology/SaaS companies. They are ARR (Annual Recurring Revenue) and MRR, customer count by cohort, CAC (Customer Acquisition Cost) and LTV (Lifetime Value), gross and net churn rate, net revenue retention, the Rule of 40 (growth % + EBITDA margin %), and the magic number, a measure of sales efficiency. ARR is formatted as currency with $, customer count as a number without $, and rates as percentages.